**Q: What does the ramp skill in Anthropic's legal-clinic plugin do?**

The `ramp` skill handles semester onboarding for students joining a law school clinic. It belongs to the legal-clinic plugin, titled "Claude for Law School Clinics", in Anthropic's GitHub repository anthropics/claude-for-legal. The onboarding has three elements: clinic procedures, a walkthrough of the plugin's tools, and practice exercises that come before any real case. Its teaching material comes from the clinic itself. During cold-start setup, the supervising professor uploads the clinic handbook, the filing guides and the local rules, and `ramp` reads those documents and teaches them interactively. The exercises let students try the tools in a low-stakes setting before they work with a real client.